**An existing file service with its own messages**

Imagine that your backend already reports a missing file in its own words, and you plan to put it behind Claude's memory. Rewriting its messages to say "The path {path} does not exist. Please provide a valid path." is optional. Whatever text you place in the tool result is the text that Claude 4 and later models read, so the documented strings for the Claude API memory tool serve as recommendations. Dropping a command is a different matter, since a client-side memory implementation has to handle all of them.